**Q: I assumed Claude could only give me text or maybe a CSV for a finance dashboard. Can it build real Office files?**

It can, using Claude's Excel, PowerPoint and PDF Skills, the same Skills that power Claude Creates Files. The Claude Cookbook notebook "Claude Skills for financial applications" (October 15, 2025) demonstrates financial dashboard creation with all three. It builds multi-sheet Excel models with formulas and charts, generates executive PowerPoint presentations, and creates professional PDF reports.

The notebook uses the Anthropic Python SDK (2.0.0 or later) with the model `claude-sonnet-5-5`. It identifies each Skill by a `skill_id`, which is `xlsx`, `pptx` or `pdf`, in an entry like this one:

```python
[{"type": "anthropic", "skill_id": "xlsx", "version": "latest"}]
```